An account manager once forwarded a quote with the plant's cost breakdown still attached. Now he wants an obvious line between what a customer may see and what stays in-house.

Step 11 of the `rfq-to-quote` skill in the Claude for Manufacturing plugin produces two delimited documents, exactly as the `quote-build` skill emits them. Each opens with its own header and closes with `=== END ===`:

```
=== CUSTOMER QUOTE — SENDABLE ===
=== END ===
=== INTERNAL COST SHEET — NOT FOR CUSTOMER ===
=== END ===
```

The outbound check runs on the first document, the customer quote. The chain then stops at Gate 4, the last of its four approval gates, where the estimator reviews the quote and releases it. Under the skill, nothing reaches a customer without that human release.